**Q: Every tool in Draup for Sales starts with either accounts_ or ecosystem_, doesn't it?**

No. The Draup for Sales listing in the Claude marketplace names four tools that have neither prefix. Two are filter-building tools:

- `build_company_filters_v3`
- `build_news_filters_v3`

The other two are deal tools:

- `customers_deals_v3`
- `deals_get_data_count`

These sit beside the account-level tools prefixed `accounts_` and the industry-level tools prefixed `ecosystem_`. Three of the four names end in `_v3`, and `deals_get_data_count` is the one that does not. Deals are one of the areas that Draup's listing says the plugin covers from Draup's proprietary data, along with priorities, buyers, signals, tech stack and hiring.